Two questions come ahead of any copywriting in an interface: what does the design need to say, and how can it best be said so that the person can navigate the experience? Claude is told to ask both before writing anything. The instruction is part of the writing guidance in the frontend-design skill, which belongs to the Frontend Design plugin in Anthropic's claude-plugins-official repository.